"I uploaded the style guide last Tuesday, and search can't find it." The complaint reaches the developer who maintains a publishing house's editorial tooling. Checking dates, she notices that Tuesday was also the day an admin added the company's own encryption key to Claude Enterprise.

The two events are probably connected. In a Claude Enterprise organization using customer-managed encryption keys (CMEK), content added on the same day the key is added might not appear in search until that content is next updated. The key itself takes effect up to a day after it's added, and project files added or updated after that point are indexed under it.

The fix is an update to the style guide's project file now that the key is in effect. She can also tell editors that other chats or files from that Tuesday might be absent from search until their next update.